**Copying a tool's name from the conversation**

A technical writer, Aiko, watched Claude Code use a tool that she would rather it left alone. She copied the label shown for that tool in the session transcript and pasted it into a deny rule. The spelling matched the screen perfectly, yet the rule did not take effect.

Claude Code permission rules need a tool's canonical name, and a deny rule that uses the transcript label instead of that name isn't applied to the tool. When the name is unrecognized, an interactive session shows a row below the startup banner ending in `matches no tool · check for typos` (v2.1.305 and later; earlier versions printed a longer warning on stderr).

Aiko looks up the canonical name in Claude Code's tools reference, runs `/permissions` and selects the rule to see where it is defined, and replaces the label with the canonical name there.